Verification is the final step of Microsoft Entra ID single sign-on (SSO) setup for Claude, and it has two checks. If SCIM provisioning is enabled (Enterprise plans and eligible Console organizations only), trigger a provisioning cycle and confirm that people appear in Claude's admin settings. Then have a test user complete an SSO login and check that the user lands in the organization's workspace.